A tester on a game studio's tools team files a bug: the text field in a colleague's Claude Code mod shows no cursor and no hint about what Enter does. Nothing is broken, because the field simply doesn't have the keyboard focus yet. A mod's `Input` element looks different in each state. Unfocused, it displays only its label and its placeholder. Once the tester moves to it with Tab, the label goes bold, a cursor shows up, and the `submitLabel` text appears after a `⏎` sign. As soon as she types, her letters take the place of the placeholder.

```javascript
Input({
  key: 'title',
  label: 'Title',
  placeholder: 'Type a title and press Enter',
  value: '',
  submitLabel: 'save',
  onSubmit: () => {},
})
```

With this code, the focused field ends in `⏎` followed by the word save.